So that any teammate can continue from the point where another stopped, humans and AI agents at Anthropic work in the same shared threads. They also agree on a task set covering who does what, have the tools their respective jobs call for, and keep descriptions of agents' roles and scopes. Anthropic's article "Building effective human-agent teams" lists these four practices as what having clearly defined roles looks like at the company.